# Comparison: `claude gateway` and `claude daemon` in Claude Code

Two Claude Code commands can run a service from a terminal: `claude gateway` and `claude daemon run`. They serve different people and different purposes.

**The gateway concerns SSO and policy.** `claude gateway` starts the Claude apps gateway server, which is self-hosted and intended for administrators placing SSO and policy in front of Claude Code. The `--config` option is mandatory and must point at a `gateway.yaml` file:

```bash
claude gateway --config gateway.yaml
```

**The daemon commands concern background sessions.** They act on the supervisor that hosts Claude Code's background sessions:

```bash
claude daemon run
claude daemon logs
claude daemon stop --any
```

The first command runs the supervisor itself in the foreground of the terminal, with its log printed there. The second follows the log file at `~/.claude/daemon.log` and keeps printing new lines until `Ctrl+C` is pressed. The third stops the supervisor together with the sessions it hosts. Its `--any` flag is the confirmation for stopping an on-demand supervisor, which is the default kind.

**Picking one.** An administrator rolling out SSO for Claude Code users needs `claude gateway`. A developer whose supervisor has become unresponsive needs `claude daemon stop --any`. If that developer wants the background sessions to survive, the command takes `--keep-workers`, and the sessions keep running for the next supervisor to reconnect to:

```bash
claude daemon stop --any --keep-workers
```